`"self_hosted"` is the Claude Managed Agents environment setting that moves tool execution onto the developer's own infrastructure. It is one of two possible values of the environment's `config.type`:

```json
{"config": {"type": "self_hosted"}}
```

The alternative is `"cloud"`, under which the container, the workspace where tools such as bash commands, file operations and code execute, runs on Anthropic's infrastructure.